Cresta's evaluation of its Conductor agent builder looks at four dimensions, because finishing a build task is not the only bar. Outcome asks whether Conductor produced the requested, usable artifact. Execution path asks whether it used the appropriate tools and required context. Quality asks how the result compares with a curated reference. Resource use asks how much time and model usage the task required.